**The grading prompt of a model grader**

A grading prompt is the text sent to a model grader, the AI model that scores outputs in a prompt evaluation. According to Claude Academy's course on Claude with Google Cloud's Vertex AI, it should be comprehensive and include four elements: a clear role definition for the grader, the original task, the AI-generated solution to evaluate, and specific output format requirements. The course's example defines the role with the line "You are an expert code reviewer."